**Q: How does the clinical-trial-protocol skill judge whether our IND might be put on hold?**

It weighs six clinical hold risk factors per 21 CFR 312.42. In this skill from Anthropic's anthropics/healthcare repository, five of them rate as high risk for an IND (Investigational New Drug application):

- a novel mechanism of action with limited precedent
- preclinical toxicology concerns that remain unresolved
- animal toxicology studies inadequate for the proposed dose or duration
- CMC concerns, meaning manufacturing, stability or quality issues
- an unsafe study design, such as unsafe dose escalation or inadequate monitoring

The sixth factor is a high-risk population of vulnerable, pediatric or critically ill patients, which the skill rates lower, at moderate-to-high.